**VSDK_SkeletonDemo as the recommended first sample**

`VSDK_SkeletonDemo` is the Zoom Video SDK Windows sample with minimal code to join a session, and the Zoom plugin's samples reference recommends starting with it to understand the basic flow. After that, the reference advises moving to either `VSDK_getRawVideo` or `VSDK_getRawAudio`, depending on one's needs. The first of those captures raw YUV420 video frames, and the second captures raw PCM audio. The reference lives in the `partner-built/zoom-plugin` folder of the `anthropics/knowledge-work-plugins` repository.